**Q: New here. Does any Claude subscription come with credits for the Claude API, or is the API always a totally separate thing?**

Three plans come with them: Claude Max, Claude Ultra, and Claude Team each include monthly credits for the Claude API. If you're on one of those plans, you receive an API credit allowance each month as part of it. The Team plan handles the allowance at the organization level. Credits for all of its seats go into one shared monthly balance, which is calculated from the seats on the plan and capped at $500. Usage of those API credits is never charged to your Claude plan.